**Our daily `axt-verify run` passes, so I take it that no event from months ago has been dropped or changed on the Activity Feed. Right?**

A passing run doesn't show that. `axt-verify run`, the scheduled check for the Access Transparency transparency log (beta), re-reads only a 7-day window of events. It re-checks what the feed served recently, not your whole history.

Covering older events takes copies of your own. Keep the events you export. To detect an older event that was removed from or rewritten on the feed, export that range from the Activity Feed again and compare it with the kept copies. You can also pass the re-export to `axt-verify events FILE`. Running that command on the kept copies proves they are still committed in the log, but it does not re-read the feed.